**After `/project/`, before the question mark**

That stretch of a claude.ai URL is all you need to identify a project in the new projects experience, and any person who can open the project can copy it. It matters after an upgrade as well. Once a classic project moves to the new experience, fresh work happens in the upgraded project, which has an ID separate from the classic project's `claude_proj_` one. The copied text is the project's `chan_` ID, which a Claude Enterprise organization sends to the beta Admin API when reading or setting project tags, the labels used to classify spend.